**Writing a parser for the endpoint that lists a workspace's service accounts. Is the response a bare array?**

No, it is an object with two top-level fields. The Claude API's List Service Account Workspace Members endpoint (`GET /v1/organizations/workspaces/{workspace_id}/service_accounts`) returns `data`, an array of `ServiceAccountWorkspaceMember` objects that represent the memberships, and `next_page`, which is either a string or null.

Your parser should iterate over `data` for the members and treat `next_page` as nullable. A string value is an opaque cursor for the following page, which you send back as the `page` query parameter. A null value means there are no more results. Calls need an OAuth access token with the `org:admin` scope, since Admin API keys are not accepted.